`ttlMs` is a number in the result of an MCP `resources/list` request (Model Context Protocol 2026-07-28 schema). It is a hint from the server for how long, in milliseconds, the client MAY cache the response before re-fetching, much like HTTP Cache-Control max-age. A value of 0 means the response SHOULD be considered immediately stale, and the client MAY re-fetch each time it needs the result. A positive value means the client SHOULD treat the result as fresh for that many milliseconds after receiving it.

```json
"ttlMs": 600000
```